A graduate student in ecology inherits a folder from a departing labmate: a weights file ending in `.pt`, some scripts, and a note saying the model was used to follow birds across video frames. He cannot tell whether his next job counts as training, prediction or something else.

The `yolo` skill in the Ultralytics YOLO plugin for Claude suits a task that doesn't yet fit one category. Its listing says to use it for "ANY task" involving Ultralytics Platform, the `ultralytics` Python package, the `yolo` CLI, YOLO model weights (`.pt` files), dataset annotation, training, validation, prediction, tracking, export or deployment. His inherited `.pt` file and the tracking work both appear in that list, so the skill applies whichever direction he takes next.